**Is tool search stuck at five results?**

*My understanding is that the Claude API's tool search tool can only ever return five tools per search. Some of our tasks involve a dozen related tools, so that seems like a hard ceiling.*

Five is a default, not a ceiling. The tool search tool lets Claude search your tool catalog and load matching definitions on demand. Each search returns up to 5 matching tools by default, but the search input has a `limit` value. Claude can set `limit` to any integer from 1 to 10,000.

Note who sets it: `limit` is part of the input Claude writes when it calls the search tool. A single search can therefore return a dozen matching tools if Claude sets `limit` high enough, or only one if it sets `limit` to 1.